**Decision guide: Claude Code on Bedrock, Vertex or Foundry**

Organizations that run Claude Code through a cloud provider were affected by two releases in December 2026. These questions show which changes apply to you.

**Do you want Haiku 5.5?** Claude Code 2.1.339 (December 7, 2026) added Haiku 5.5 to `/model` on Bedrock, Vertex and Foundry. If the model isn't listed on one of those providers, check your version with `claude --version`.

**Which credentials apply on Vertex AI?** If your organization uses Vertex AI and is managed in Anthropic's Enterprise Admin Console, the Google sign-in that version 2.1.340 (December 8, 2026) added to `/login` applies to you. It takes the place of your personal gcloud credentials. Both conditions are part of the feature: Vertex AI and management in that console.

**Do you operate a self-hosted runner?** Version 2.1.340 made a breaking change here. Runner sessions were changed to use whichever cloud provider and sign-in command appear in `managed-settings.json`, and they run on your cloud bill. If you want sessions on that provider, keep the entries. If you don't, delete them before you update.

**Should the effort level be fixed for the organization?** If so, an admin can use `lockedEffortLevel`. Version 2.1.340 added it to managed settings, the settings that admins control, to lock the effort level for their organization.